**My first attempt to delete a draining bucket's External Storage came back 400 `external_storage_in_use`. Did I do something wrong?**

Not necessarily, since that is what the first call returns. In Enterprise Frontier Safeguards (EFS, in beta), an External Storage is Anthropic's record of your customer-owned Amazon S3 bucket. When the status is `draining`, meaning the bucket has been detached from its last workspace, the first Admin API delete gives a 400 error with `external_storage_in_use`.

To learn what happened, get the External Storage and read `status.removal_started`. A value of `false` means you should read the error's message, which says what to do. A value of `true` means the removal has started and you can't undo it. In that case, send the delete again every few minutes until it succeeds.